Reading the raw JSON behind a field that the response struct already defines takes one call in the Anthropic Go SDK. Say you want the ID of a Claude API message as a raw JSON string. Go to the struct's `JSON` field, pick the entry for that property, and call `Raw()` on it. For a `message` returned by `client.Messages.New()`, the full expression is `message.JSON.ID.Raw()`.

```go
fmt.Println(message.JSON.ID.Raw())
```